An engineer at a nonprofit wants a short Python script that prints what has been saved for Claude on the volunteer-coordination Slack channel, so that she can stop asking an admin for screenshots.

The Claude Tag API's Get Slack Channel request does this. The API is in beta and available to Claude Enterprise organizations only. She puts an Enterprise Admin API key in the `ANTHROPIC_API_KEY` environment variable, finds the channel's `slch_` ID by filtering List Slack Channels with Slack's IDs, and runs this with the Python SDK:

```python
import anthropic

client = anthropic.Anthropic()

channel = client.beta.organization.claude_tag.slack_channels.retrieve(
    "slch_011CZkZmRt4vNq8sHbYw2KdX"
)

print(channel.settings.enabled)
```

Her own ID replaces the example one. Because the call omits `include_inherited`, it reads the channel's stored values, and a setting that the channel inherits is `null` in the JSON.